**Q: My Claude Code status line is pretty long. What happens when a notification shows up and there's no room next to it?**

The notification moves to a row below your status line. This situation arises outside fullscreen rendering, where Claude Code shows notifications on the same row as your custom status line, with system notifications like auto-updates on the right side. In fullscreen rendering, notifications already have a row of their own. It's still worth keeping your script's output short, since the status bar has limited width and long output may get truncated or wrap awkwardly.